A reply from the Anthropic Messages API can contain a thinking block with a signature, and a client that sends the reply back on its next request has to preserve such blocks exactly as they arrived. Calling the API directly leaves each reply's content blocks untouched. For that reason the Rust version of the MCP (Model Context Protocol) client tutorial, docs version 2026-07-28, makes its Messages API requests to `claude-haiku-5-5` itself, using the `reqwest` crate.